A build engineer spends much of the day watching long shell commands run inside his coding assistant. He can see how long a command has been running but wants to know how close it is to being cut off. He would also like to change the words that appear beside the activity spinner.

Claude Code 2.1.23 covered both. It changed Bash commands to show the timeout duration alongside the elapsed time, so the two figures appear together and he can compare them while a build runs.

For the wording, the release added a setting named `spinnerVerbs`. It makes the spinner verbs, the words displayed with the spinner, customizable. Both the timeout display and the `spinnerVerbs` setting date from version 2.1.23.